A grateful family and an annoyed website visitor end up in the same category among the sample tickets that Anthropic's routing prompt shows to Claude. The family writes to thank considerate staff. The visitor complains that ad pop-ups cover the screen and asks for the address on file in the account. Their tones are opposite, yet neither message concerns `Order Tracking` or `Refund/Exchange`, and both examples carry the combined label `Support, Feedback, Complaint`.